How does a developer release a revised edition of a skill on Claude Platform under the ID it already has? In the Skills API, each skill owns a collection of versions located at `/v1/skills/{id}/versions`. Sending `POST` to that collection, with the existing skill's ID in place of `{id}`, creates a new version of that skill. This operation, `POST /v1/skills/{id}/versions`, goes by the name Create Version.